Holding a request body that is already serialized as bytes, a developer on a museum audio-guide backend is about to call an undocumented endpoint with `client.Post` in the Anthropic Go SDK. The plan was to decode the bytes into a map first, on the assumption that only maps are accepted.

That step can go. In `client.Post(ctx, path, params, &result)`, `params` can be an `io.Reader`, a `[]byte`, an `encoding/json` serializable object, or a "...Params" struct defined in the library. The output side is similarly flexible: `result` can be a `[]byte`, an `*http.Response`, an `encoding/json` deserializable object, or a model defined in the library.

```go
params := []byte(`{"my": "object"}`)
var result map[string]any
err := client.Post(context.Background(), "/unspecified", params, &result)
if err != nil {
	panic(err)
}
```

The bytes go in directly, and the reply is deserialized into a map. The path and body shown are placeholders.